Three parts of a conversation are risky to modify when upgrading Claude models: earlier messages, the tools, and the system prompt. On December 21, 2026, Anthropic flagged such edits as an example of what can break when code moves from Claude Opus 5.5 to Claude Opus 5.6, and equally from Claude Sonnet 5.5 to Claude Sonnet 5.6. Before changing models, a developer should go through the Claude Opus 5.6 migration checklist or the Claude Sonnet 5.6 migration checklist, whichever applies.